**Copying responses and keeping context in Claude Code**

To copy one code block or a whole reply in Claude Code, a user runs `/copy`, which opens an interactive picker when the response contains code blocks. Anyone who always wants the entire reply can choose "Always copy full response," an option from version 2.1.63 that makes later `/copy` commands bypass the picker. The command itself dates from version 2.1.59, the release in which Claude began automatically saving useful context to auto-memory, managed through `/memory`.